**PreToolUse in the PayPal plugin for Claude**

`PreToolUse` is a component included in the PayPal plugin for Claude, and it runs before a tool call. The Claude marketplace listing for the plugin names it alongside the PayPal Sandbox connector, the skills `paypal-best-practices` and `paypal-routing`, and the five slash commands `/doctor`, `/explain-error`, `/sandbox`, `/setup` and `/test-accounts`.